Exclusions in Inference hooks let a Claude Enterprise organization exempt some members from enforcement, where enforcement means the allow or deny check by the organization's AI security server. An exclusion reaches a member only under two conditions at once: the member is set to **Custom roles**, and the member is assigned a role that was chosen for the exclusion. Meeting just one of the two conditions doesn't exempt anyone.